Fan sites are messy, and the builder of a concert-setlist archive wonders what `claude-haiku-5-5` actually receives from them: invisible paragraphs in the markup, odd tab names, failure messages from downloaded posters?

With the browser use tool (`browser_toolset_20260801`), page content gets to the Claude API only through the tool results your application returns, so you control the answer. Assemble page reads from what the page renders, either the accessibility tree or the visible text. Raw DOM source would carry hidden text along to Claude.

Whatever you do return is untrusted input. That covers the page body and also the values you report in a `browser_state` block: tab titles, tab URLs, and the `url`, `path`, and `error` of each download. A tab title deserves the same suspicion as a stranger's comment on the page.